A small firm converts old municipal payroll programs into modern code. Its developer wants to load a whole legacy codebase at once and get very long rewrites back, and she has seen two model names without knowing which one she can call.

Anthropic launched both on June 9, 2026. Claude Fable 5 (`claude-fable-5`) was then its most capable model open to all customers, while Claude Mythos 5 (`claude-mythos-5`) was for Project Glasswing participants. A firm outside that project would choose `claude-fable-5`.

The two models suited this work equally on size: each supported a 1M token context window by default and 128k max output tokens, and each had adaptive thinking always on. One condition applied to Claude Fable 5 at launch: it required 30-day data retention and was not available under zero data retention.